Checking an exchange rate or the global price of gold, silver, oil, natural gas or an agricultural good is possible in Claude through a market data plugin. Its tools include `BRENT`, `COPPER`, `ALUMINUM`, `CORN`, `COFFEE` and `ALL_COMMODITIES`, and it also covers forex and currency rates. The plugin is the Alpha Vantage MCP Server from the Claude marketplace.